Compiled schemas from strict tool use (`strict: true` on a Claude API tool, which makes Claude's inputs follow a JSON Schema) are cached by the API separately from message content. The cached copies do not receive the same protections for protected health information (PHI) as prompts and responses do. This explains an apparent tension: the feature is HIPAA eligible, yet PHI is prohibited in tool schema definitions.